Rosa runs a two-location bakery and wants one quick briefing on her business each morning. Her nephew, who helps with the tech, asks what usually goes wrong when an assistant assembles that briefing from several tools. The business-pulse skill in Anthropic's small-business plugin has a file on exactly this. The plugin lives in the anthropics/knowledge-work-plugins GitHub repository, and the skill's reference file `gotchas.md` lists four known failure modes, each written as a Good / Bad pair:

1. QuickBooks returns an unexpected state.
2. Gmail auth fails mid-pulse.
3. Claude asks permission before pulling data.
4. Claude writes to Slack without explicit confirmation.

Each entry explains why the failure matters, then shows the wrong behavior beside the right one. The file's path is `small-business/skills/business-pulse/reference/gotchas.md`.